A Go service that manages Agent Skills on the Claude API and wants the current response format has two edits to begin with. Its SDK calls move from `client.Beta.Skills` to `client.Skills`, a change that C# code makes too, and any raw HTTP requests stop carrying the beta header. Java and Rust code goes from `client.beta().skills()` to `client.skills()`, PHP goes from `$client->beta->skills` to `$client->skills`, and Python goes from `client.beta.skills` to `client.skills`. The header being removed is `anthropic-beta: skills-2025-10-02`. Nothing forces the change: integrations that still send it continue to work with beta shapes.